**Questions and answers: Claude Managed Agents and Terraform**

*Can Claude Managed Agents resources be managed with Terraform?*
Yes. The Anthropic Terraform provider, which is in beta, covers Claude Managed Agents resources. The provider lets users manage resources of the Claude Platform as code.

*Which Managed Agents resources does Anthropic name?*
Anthropic gives four examples: agents, environments, vaults, and skills. A team that wants to keep an agent and a skill in Terraform code is working with two of the named resources.

*When and where did Anthropic announce the provider?*
The announcement appeared in the Claude changelog on Dec 3, 2026. Its summary line read: "The Anthropic Terraform provider is now available in beta, so you can manage Claude Platform resources as code."

*What is the changelog entry called?*
Its title is "Manage the Claude Platform with Terraform."

*How does the changelog label the entry?*
It files the entry under the API account type, the Engineering department and the CLI surface.

*What release stage did the announcement describe?*
Anthropic described the provider as a beta on Dec 3, 2026, and the Claude changelog tagged the entry Beta. The coverage of agents, environments, vaults and skills was announced as part of that beta release.